**We use JetBrains Remote Development. I was about to add the Claude Code plugin on my laptop, since that's where I see the editor. Is that the right place?**

No. With JetBrains Remote Development, the Claude Code plugin must be installed on the remote host, not on your local client machine. Your laptop is the client in this arrangement, so it's the wrong side for the plugin.

To put it on the host, go to **Settings → Plugin (Host)** and install the Claude Code plugin from there. The "(Host)" label marks the page that the remote installation goes through.

If you already installed the plugin locally and the Claude Code features don't appear in your IDE, check whether the plugin is installed on the remote host.